Priya maintains an internal build tool that her team downloads from a company package server, and that server demands a token. She wants the tool installed before Claude starts work in a Claude Code cloud session, and her first idea is to paste the token into the script.

Claude Code cloud environments have a way to supply the key to a setup script, the Bash script that runs before Claude Code launches. Priya adds a network secret for the host the command calls, then writes `with-network-secrets` in front of the command. When that command honors `HTTPS_PROXY`, as `npm` and `curl` do, its HTTPS requests to the host get the secret. Certain hosts, `registry.npmjs.org` among them, don't get one.

There is a risk to weigh. The prefixed command and anything it starts, such as a package's install scripts, can make requests with any of the environment's network secrets and with the session's GitHub access.